`defer_loading: true` should not be set on every entry in the `tools` array of a Claude API request; at least one tool should stay non-deferred, and a tool search tool qualifies. An all-deferred request returns a 400, with one exception that needs two conditions together: the request sends the `inline-tools-2026-09-15` beta header, and `messages` contains a `tool_addition` block. The exception has a cost, since the first tool defined by value (written out in full in a message) causes one full cache miss.